**Why a Cowork session may not know about earlier work**

If a new Claude Cowork session lacks details from a previous task, the reason may be where it was started. Little carries over into a standalone session: the global instructions the user wrote as a brief for all sessions, plus Claude's own automatic memory when memory is on and the task runs remotely. Beyond those, the session begins fresh. That is the behavior of sessions held outside a project, the workspace where Claude builds memory from each conversation about one stream of work.